**Q: One of the customers on our Claude-powered platform asked about using Anthropic's Cyber Verification Program through us. What's our part in that?**

Send them a link to the Verification Portal. That's the route when an end customer, meaning a customer who uses Claude through your product or platform, wants to use an Anthropic program through your platform. The Cyber Verification Program is one example of such a program, and the portal link is also what you send for an end customer who wants another Anthropic program.

This task belongs with user profiles on the Claude API, the feature that lets Anthropic distinguish each end customer's traffic from your own usage and from that of your other end customers.